**Drawing something inside the session**

Lucía builds developer tooling and is comfortable in JavaScript. She would like Claude Code to show a small status panel of her own and to offer a new command, and today she keeps a second terminal window open to fake the effect.

The fitting feature is a hooks module in a Claude Code plugin. A plugin is a directory of components that Claude Code loads as one unit, and hooks are what Claude Code runs at points in its lifecycle. A hooks module contains hooks written as JavaScript functions, and these can also draw panes and add commands, which covers both of her wishes. Once her plugin includes a hooks module, it is called a mod. Mods are not only written by users: some come built into Claude Code.